A ski-and-board rental shop's staff screen shows cards for the fitting tips that its agent has saved. The titles appear but the text area is blank, although opening a single tip directly shows everything.

The tips are memories in Claude Managed Agents (beta): text documents inside a memory store. Whether a memory's `content` field is populated depends on the `view` parameter. List endpoints accept `"basic"` or `"full"`, while GetMemory (`retrieve` in the SDK) defaults to `"full"`, which is why the single tip arrives with its text.

For cards that display text, the list call asks for the full view explicitly:

```
GET /v1/memory_stores/{memory_store_id}/memories?view=full
anthropic-beta: agent-memory-2026-07-22
```

A screen needing only titles can request `view=basic` and fetch each tip with `GET /v1/memory_stores/{memory_store_id}/memories/{memory_id}` when tapped.